**Models API: reporting support for `between_tools` thinking**

The Models API started describing one more thinking option on October 15, 2026. Both of its endpoints added the field `capabilities.thinking.types.between_tools`:

```
GET /v1/models
GET /v1/models/{model_id}
```

For each model, the field reports whether a request may use this setting, which turns off up-front thinking:

```
thinking: {type: "between_tools"}
```

The list endpoint covers many models in one call, while the second endpoint answers for a single model ID.